**Is there anything in the Claude marketplace for working with InsightVM vulnerability data? My team uses Rapid7 and I'd like to dig into the findings from Claude.**

Yes. The Claude marketplace lists a plugin called Rapid7 Bulk Export. Its purpose, in the listing's words, is to "Export and analyze Rapid7 InsightVM vulnerability data via SQL queries". That covers two jobs: getting the vulnerability data out of InsightVM in bulk, and then examining it with SQL. The plugin pulls its data through the Rapid7 Bulk Export API and gives Claude query tools to run against it. The listing page has an "Add to Claude" link for installing it.